# Reference card: local token endpoints for Claude API federation on Azure

An Azure managed identity lets a resource obtain a JSON Web Token (JWT) from Microsoft Entra ID through an endpoint local to the platform. Under Workload Identity Federation, the workload then exchanges that JWT with Anthropic to call the Claude API. Five platforms follow this path, and they split across two endpoints that become available after an identity is attached.

| | VMs and VM Scale Sets | App Service, Functions, Container Apps |
| --- | --- | --- |
| URL | `http://169.254.169.254/metadata/identity/oauth2/token` | The value of the `IDENTITY_ENDPOINT` environment variable |
| Header | `Metadata: true` | `X-IDENTITY-HEADER`, set to the value of `IDENTITY_HEADER` |
| API version | `api-version=2018-02-01` | `api-version=2019-08-01` |

The fixed address in the VM column is the Azure Instance Metadata Service (IMDS). It is unreachable from App Service, Functions and Container Apps, so a helper that serves both groups has to switch the URL, the header and the API version together.

Azure Kubernetes Service (AKS) is absent from the table on purpose. Workloads on AKS obtain their token through Entra Workload Identity and do not follow the managed identity path described here.

A correctly formed request still fails if the tenant lacks the app registration and service principal that represent the Claude API audience. The message reads "resource not found in tenant", and the code tells you which service answered. The managed identity endpoints in the table return `AADSTS50001`. The Entra token endpoint returns `AADSTS500011` for the same missing registration.